A parent volunteer helping in a fifth-grade room notices one group debating old letters and photographs while another group fills in drill sheets. She asks the teacher whether tiering has to look like that.

According to rule R2 in the social studies reference of Anthropic's `k12-lesson-differentiation` skill, it should not. The rule says engagement must be preserved at the Below tier, the version for students below proficiency level. Claude is told not to assign rich primary sources or compelling essential questions to the At and Above tiers while giving worksheet drills to Below. In the reference's words, all tiers engage the same essential question and source context "with different supports, not different tasks." Tiers built this way would have both groups working on the same question, with more support for one of them.